A test automation engineer is about to write a new step and suspects a colleague has already defined something similar. The team's tests are in Cucumber Studio, and she wants an AI assistant to check what already exists so she doesn't duplicate it.

Cucumber Studio MCP, a Model Context Protocol (MCP) server from the Claude plugin marketplace, lists access to reusable test steps among its features, and it lets AI assistants retrieve action words from Cucumber Studio. It provides three tools for action words:

```
cucumberstudio_list_action_words
cucumberstudio_get_action_word
cucumberstudio_find_action_words_by_tags
```

As their names indicate, the first lists action words, the second gets a single action word, and the third finds action words by tag. The engineer's check can draw on `cucumberstudio_list_action_words` for an overview or on `cucumberstudio_find_action_words_by_tags` for a narrower search.